Before her team's project kickoff, Amara, an organization Admin at a research consultancy, wanted to set up access to a model that might not be generally available. She searched the Claude Console for a switch to turn it on and found nothing.

Nothing appears because her organization has not been issued anything yet. Enabling a program in the Claude Console requires that the organization already has a grant, which is the access Anthropic issues to an approved organization. Grants appear only after Anthropic issues one, so an Admin cannot create one from inside the Console. Amara's next step is to visit Anthropic's Verification Portal, see which programs are available, and apply to the specific one her team needs. After approval and issuance, she can enable it for workspaces from Organization settings > Programs.